Under Claude Tag read-only mode, a Claude Tag Bundle that is neither the on-call Bundle nor a channel's own Bundle is locked in three kinds of place: channels, group direct messages, and workspaces. People can't attach it there, detach it from there, or delete it while it's attached there. Attaching or detaching it anywhere else is allowed, for example on the Slack defaults (Claude Tag's **Slack** page in claude.ai). The mode goes with the Claude Tag API, a beta for Claude Enterprise organizations only.